**Can a script stop an outdated rules file from loading?**

Arjun inherited a codebase with an old `CLAUDE.md` in a legacy folder, and its advice contradicts current practice. He noticed that Claude Code can run a script when instruction files enter Claude's context, and he hoped to have that script reject the outdated file.

The event he found is `InstructionsLoaded`, a hook event that fires when a `CLAUDE.md` or `.claude/rules/*.md` file is loaded. It exists for observability and runs asynchronously. It supports neither blocking nor decision control, so a hook on it can't prevent or modify the load. Claude Code discards its JSON output fields, such as `systemMessage` and `continue`.

Arjun can still use the hook to log each time the legacy file loads, using the `file_path` value in its input. To fix the conflict, he edits or removes the file.